# A Conversation About Linked Cloud Accounts During Team Onboarding

**New engineer:** Our security team is approved for Anthropic's Cyber Verification Program. Why did we also have to link the AWS account that calls Claude?

**Lead:** The approval gives our organization more access, but Anthropic had no way to know that the AWS account was ours. Linking proved that we administer it, so the program can apply there. A Google Cloud project or an Azure subscription can be linked for the same purpose.

**New engineer:** When would I need to request another link?

**Lead:** There are three triggers. We use Claude through AWS, Google Cloud, or Microsoft Azure and want an Anthropic program to apply. We begin using Claude in one more account, project, or subscription that needs the same programs. Or we send user profile IDs from Amazon Bedrock or from Claude Models on Google Cloud (Google managed).

**New engineer:** Then once we link, the program follows us to every platform?

**Lead:** Only to platforms that offer it. A link can't change that. Check the Claude Help Center, which lists where the Cyber Verification Program is available.

**New engineer:** I saw a **Refresh** button on one account in the Verification Portal but not on another.

**Lead:** You reach it by opening an account from the **Linked accounts** page. It shows only for an AWS account or Google Cloud project that was linked through the standard "Link a cloud account" steps. We'd use it after setting up Claude Platform on AWS or Claude Models on Google Cloud (Anthropic managed) in an account that's already linked. Check for reasons to wait first, since we can't undo the resulting link ourselves.